A software engineer supports a team of pharmacologists who keep asking for the same thing: find the papers on a question, pull the data out of them, and hand back something organized. He wants those steps to be callable by software.

The Elicit plugin, listed on the Claude marketplace, covers three such steps, and its listing says they all work programmatically. The first is searching for relevant literature using natural language queries, meaning requests phrased in ordinary words. The second is creating structured reports that extract data from papers and synthesize it across them. The third is retrieving the detailed results of those reports.

For his pharmacologists, that means a question can be posed in plain language, a report can be built across several papers, and the detailed results can then be fetched.